**`demo-app/` in the Sentry autofix quickstart**

`demo-app/` is a small Express checkout service shipped with the Sentry autofix quickstart for Claude Managed Agents (`managed-agents/sentry-autofix` in `anthropics/claude-quickstarts`). It contains a real bug on which to try the fixer: any cart without a coupon code returns a 500. The service is instrumented with `@sentry/node`, so it gives the quickstart an error in Sentry to fix with a pull request.